A judge has ordered both sides in a landlord-tenant case to report on where things stand ahead of a conference. The housing clinic student representing the tenant has never written such a document and needs a starting draft.

The command `/legal-clinic:status court` runs the court mode of the `status` skill, in the legal-clinic plugin from Anthropic's anthropics/claude-for-legal repository. It drafts a formal status report for a judge or clerk, specific to what the court needs. Often that is a report the court ordered or a statement in advance of a status conference.

The draft has four numbered parts. It gives a brief procedural history, then the current status of discovery, motions or settlement, then outstanding matters, and finally proposed next steps or scheduling, if the court wants input. The skill only drafts: the professor reviews, and filing follows clinic procedure.